**My code doesn't send a `thinking` parameter at all, so Claude Opus 5 won't think, right? That's how it worked for me on Opus 4.8.**

It worked that way on Opus 4.8 and Opus 4.7, where leaving `thinking` out of a Claude API request meant no thinking. Claude Opus 5 reverses the default. Thinking is on unless you say otherwise, and a request with no `thinking` parameter runs adaptive thinking, the mode that needs no fixed token budget. Omitting the parameter on Opus 5 is equivalent to sending `thinking={"type": "adaptive"}`. So the same request body that produced no thinking on Opus 4.8 or 4.7 runs with adaptive thinking once it targets Claude Opus 5.